The API keys page in the Claude Console (`platform.claude.com/keys/api-keys`) is where a migration to Workload Identity Federation, the short-lived token alternative to a static Claude API key, ends. Before deleting the old key there, unset `ANTHROPIC_API_KEY` in every place it is injected: CI secrets, container environment and shell profiles. Then rerun `ant auth status` and check that the federation source wins. Delete the key only once the workload is running on the federated token.